**One delegation, two viewpoints in a Managed Agents multiagent session**

When agents in a Claude Managed Agents (beta) session message each other, the event name you see depends on which thread's stream you're reading. Take a task handed from the primary agent to a subagent. From the primary thread's side it is outgoing, so it's labeled `agent.thread_message_sent` there. From the subagent's side it is incoming, so the child's stream labels it `agent.thread_message_received`. Read "sent" as "this thread sent it" and "received" as "it reached this thread from another."